**The create call for my Claude Tag Bundle credential succeeded, so the key must be valid. Can I call it done?**

Not yet. A successful response from the Claude Tag API (beta, Claude Enterprise organizations only) says nothing about whether the key works, because the API never tries the secret against the outside service when you add the credential.

Check it by real use. Wait about a minute after creating the credential, then go to a Slack channel where the Bundle is attached and ask Claude to use the service. For a billing API credential, that could be a request to look something up in the billing system.